**`slack_workspace_id` query parameter (Claude Tag, beta Claude API)**

`slack_workspace_id` is an optional query parameter of `GET /v1/organizations/claude_tag/slack_workspaces`, the Claude Tag endpoint for listing Slack workspaces. It narrows the response to a single workspace. The value is Slack's identifier, the one found in the workspace object's `slack.workspace_id`, and not the object's `id`. When the parameter is present, `data` contains only that workspace, or is empty if the workspace is not set up.

```bash
curl "https://api.anthropic.com/v1/organizations/claude_tag/slack_workspaces?slack_workspace_id=T0123ABCD" \
    -H 'anthropic-version: 2026-10-21' \
    -H 'anthropic-beta: experimental-claude-tag-2026-10-21' \
    -H "Authorization: Bearer $ANTHROPIC_API_KEY"
```